**One `effort` value for all our computer use models?**

*We route desktop tasks across Claude Opus 4.7, Claude Opus 4.6 and Claude Sonnet 4.6. Can a single default `effort` cover them?*

Use two defaults. For the `computer_20251124` tool on the Claude API, Anthropic's internal benchmarking suggests these `effort` settings:

| Model | Suggested default |
| --- | --- |
| Claude Opus 4.7 | `high` |
| Claude Opus 4.6 | `medium` |
| Claude Sonnet 4.6 | `medium` |

On Claude Opus 4.7, drop to `low` for high-throughput or cost-sensitive workloads. On Claude Sonnet 4.6 and Claude Opus 4.6, `medium` gives the best accuracy-to-cost ratio. The suggestions apply to `computer_20251124`, the only computer use version that these three models support, and that version requires a beta header.